At a regional newspaper, reporters brainstorm in claude.ai, the web team works in Claude Code, and an archive-research agent runs on Claude Managed Agents. The sole developer has blocked out a week to make all three safe against rejected requests caused by altered history.

That week is unnecessary. The prefix check, which models with preserved thinking such as Claude Opus 5.5 and Claude Sonnet 5.6 run on returned thinking blocks, fails when `system`, `tools`, or an earlier message changed after a block was produced. When Claude Code, claude.ai, or Claude Managed Agents manages the conversation history, the developer has nothing to change. The same holds for code that calls no model with preserved thinking.

A script of the newspaper's own that builds requests to Claude Opus 5.5 and sends thinking blocks back would fall outside these exemptions and would need review.